A bookkeeping practice hosts the connection for its invoice assistant on one Docker Compose machine. The developer intends to spread the credential swap over several terminal tabs while doing other work.

Two conditions apply before replacing the connect token of a Claude Enterprise MCP tunnel on Docker Compose. The first concerns capacity. For a short time a second tunnel client runs beside the old one, so the tunnel has to be below its tunnel client limit. If the new client's log shows `at capacity`, the second client must be removed and the cause corrected before trying again.

The second condition rules out the tabs: all steps run in one shell. The steps set the variables `OLD` and `NEW` to identify the two containers, and later commands use them, including the recovery commands. The developer opens that shell in the install's deployment directory.